**Q: To edit a federation rule in Anthropic's API I'd send a PATCH, and to archive it a DELETE. Correct?**

No, both operations use `POST`. In Anthropic's beta Organization API, Update Federation Rule is a `POST` to the rule's path, and Archive Federation Rule is a `POST` to that path with `/archive` added:

```
POST /v1/organizations/federation_rules/{federation_rule_id}
POST /v1/organizations/federation_rules/{federation_rule_id}/archive
```

Put the rule's ID in place of `{federation_rule_id}`. Authentication is the same for both calls: an OAuth access token with the `org:admin` scope, obtained from `ant auth login --scope org:admin` or from a workload identity federation rule. Admin API keys are not accepted for updating or archiving a rule.